What a developer with a slow Claude API application needs is either a reduction in wait that holds up or a direct reply to the question they asked. A written overview of latency delivers neither. The claude-api skill meets this need with a workflow aimed at time per completed task. It can be reached through an ordinary sentence about latency or through `/claude-api latency-optimize`, followed by whatever defines the job: a target, a question, a path or a change worth trying.